**Q: Floot plugin tools: anything for images, or is it only files, database and publishing?**

There is more than that. The tool list for Floot, a plugin in the Claude marketplace for building and hosting websites and mobile apps, includes `generate_image`, which is the one named for images. Four other tools also fall outside the file, database and publishing groups: `fetch`, `get_current_context`, `get_guide` and `get_guides`. The last two are separate entries, one singular and one plural. These five appear in the same list as tools such as `edit_file`, `query_database` and `publish_app`. The Floot plugin works in Claude, Claude Code and Cowork.